# Troubleshooting: returning to an SSH task in Claude Desktop

In a Claude Desktop SSH session, Claude Code runs on a remote machine and can keep working while you're away. To pick the task up again, open its SSH session in Desktop. The entries below cover what can go wrong.

## `Claude Code on <host> stopped when its sign-in ended`

**Cause:** With a Claude account, Desktop signs Claude Code in on the remote machine. A task waits or stops when that sign-in expires.

**Fix:** Select **Try again**, or send a message. The same two options apply whenever the task stopped before it finished.

## `Claude can’t edit files`

**Fix:** Start a new session.

## Desktop doesn't reconnect after an update

**Cause:** Desktop updated while the task was running, and it can't always reconnect to a task in that situation.

**Prevention:** Bring Desktop up to date before you start any long task.

## Desktop reconnects to a different machine

**Cause:** The value in the connection's **SSH host** field leads to more than one machine. A cluster address that is served by several login nodes is a typical case, and the machine that Desktop reaches on return may not be the one running your task.

**Prevention:** Save the hostname of one specific machine as the **SSH host**, so that Desktop comes back to the machine where the task runs.